Adding one more beta header on the second request of a stopped Claude turn breaks the general rule for resuming, and rewriting a block that was already complete does too. The user profile and every field outside the changeable list must match as well. What may differ includes the appended blocks, the token, the latest `container` ID, and the changes documented for other features and for refusals and fallback. These requirements come from Resumable Messages, a Claude API beta feature.